To monitor the Claude Code Agent on AWS, an operator can track ECS CPU and memory utilization, the throughput and IOPS of the EFS file system, the custom metrics `SessionSuccess` and `SessionDuration`, and log insights queries. These four items are recommended as material for custom CloudWatch dashboards that the operator creates. The recommendation is found under "Monitoring" in `infrastructure/README.md` of riv2025-long-horizon-coding-agent-demo, an Anthropic repository that was built for the AWS re:Invent 2025 demo and is now archived.